**Tracing how a Safety Case got closed**

On Claude Models on Google Cloud (Anthropic managed), a Safety Case closes when someone responds to it, and the Admin Activity audit logs are where Google Cloud records that action. The request to look for is `POST /v1/compliance/review/cases/{id}/respond`. Whoever sent it successfully held the permission `complianceReviewCases.update`. Among the three predefined IAM roles, only `roles/claude.admin` grants that permission, so the User and Viewer roles cannot close a case this way.